**Checking on Claude Code's background-session supervisor**

Diagnosing trouble with Claude Code background sessions can start with the supervisor that hosts them: is it running, which version is it, where is its socket directory, and how many workers does it have? State, version, socket directory and worker count all come from a single command, shown here. An exit code of 1 from it signals that the supervisor is not running.

```bash
claude daemon status
```